**Telling generally available pull request features from beta ones**

A Team or Enterprise admin deciding which GitHub pull request automation is past beta will find one agent that qualifies. Reviewing a change for logic errors, security vulnerabilities, and broken edge cases has reached general availability; that is Code Review. Pushing fixes and applying an approval policy are both still public beta features, handled by PR Steward and Claude Approvals respectively. Together these agents make up Claude Ship.